**Questions from a team building a run monitor for Claude Managed Agents (beta)**

A session with dynamic workflows lets its agent start *workflow runs*, for which the server creates threads to handle work with many pieces. These answers cover how a monitoring screen learns the state of those runs.

*Which endpoint returns a session's runs?*
None does. Runs are visible only through session events. When the monitor reconnects, it lists the session's events with `types[]` set to `workflow_run.created` and `workflow_run.status_ended`. A run that has the first event and lacks the second is open.

*How do we label an open run as running or idle?*
Put `workflow_run.status_running` and `workflow_run.status_idle` in the same `types[]` filter and take each open run's newest status event. A run may have no status event yet, so the screen needs a state for that case.

*Can we show "working" whenever the newest event is `workflow_run.status_running`?*
That label would overstate it. The event doesn't mean that any thread is at work, and a run paused after an interrupt might still appear as running.

*Does the session's own status tell us whether runs are open?*
Only in part. A running run holds the session in `running`, and the single `session.status_idle` possible in that time has stop reason `requires_action`, sent when no thread is working and one is waiting on the client. A paused run has no such hold, so the session can go idle with paused runs open, and a client that breaks out of its loop on idle can leave too early.

*An operator interrupted the session and a run paused. Should the job show as finished?*
No. A run paused by the client's interrupt remains open, and the session's work isn't done for as long as it stays paused.